One intervening `terraform apply` is enough to hide a certain outside change from your drift checks. The change in question is someone enabling a federation rule in another workspace, and with the Anthropic Terraform provider a refresh-only plan shows it only when no apply has run in the meantime. To catch edits made outside Terraform, schedule an ordinary plan, and put the refresh-only plan on that same schedule. The two commands are:

```bash
terraform plan
terraform plan -refresh-only
```